To see which product, member or RBAC group produced artifacts, a request to the Claude API's `GET /v1/organizations/analytics/artifacts` (Get Artifact Activity) has to ask for that breakdown with `group_by[]`. Grouping by product adds `product` to the rows, grouping by member adds `user_id`, and grouping by RBAC group adds `rbac_group_id`; a dimension that was not grouped does not appear. Group rows can overlap, since a user counts toward every group held that UTC day. A readable group label comes in `rbac_group_name` when name resolution is available, and it is null for deleted groups or unresolved names.